`generate_prompt(schema, query)` builds the basic prompt in the Claude Cookbook guide "Text to SQL with Claude" (September 23, 2024). The Python function opens with a sentence that sets Claude's role, puts the database schema in `<schema>` tags and the user's question in `<query>` tags, and closes by asking for nothing but the SQL, wrapped in `<sql>` tags.

```python
def generate_prompt(schema, query):
    return f"""
You are an AI assistant that converts natural language queries into SQL.
Given the following SQL database schema:
<schema>
{schema}
</schema>
Convert the following natural language query into SQL:
<query>
{query}
</query>
Provide only the SQL query in your response, enclosed within <sql> tags.
"""
```